A prompt writer has seven system prompts open side by side and must decide what to carry over when specialist agents are absorbed into one. In anthropics/single-agent-loop-kit, the support-desk example plan from the 2026-10-08 audit handles this in a part called "Prompt notes". It records what the fold step, where a subagent moves into the main agent, will need from each prompt.

Four kinds of content are noted. Hard limits that belong in tools include the returns eligibility rule. Persona to drop includes the "Remy" character in the returns prompt. Instructions about other agents include the orders line "Do not speculate about delivery dates. That is the shipping team's job". Router rules that conflict include orders before shipping against shipping first for timing.